**How portable is Claude Opus 5.6's reasoning?**

*I store transcripts, thinking blocks included, and replay them wherever: other models, another team's account. That was fine on Claude Opus 5.5. Still fine?*

There are two new limits. Claude Opus 5.5's thinking blocks carry over to several other models and aren't tied to an account. Claude Opus 5.6's blocks don't carry over, so the API drops them from requests to other models. They also work only in the account that produced them or a linked one, and the API drops them elsewhere.

Keep sending the full history so that Claude Opus 5.6 can read its blocks if you switch back. With several accounts (organizations, on the Claude API), continue each conversation where it started.